**On-call runbook: 4xx errors from agent sandbox code**

Use this runbook when code that an agent runs gets an error from the Claude API.

1. **Confirm the setting.** The restrictions covered here belong to Claude Managed Agents, the beta that uses the header `managed-agents-2026-04-01`. They concern calls that start in a cloud sandbox with `limited` networking. A call from elsewhere is outside this runbook.

2. **Note the status code.** Restricted calls return 400, 403, or 404, so a 403 is only one of the possible signs.

3. **Read the message.** A Messages API call made with a key from another Claude organization, such as the company's second one, returns a 403 with this text:

   ```text
   Access restricted by network policy. Contact IT Administrator.
   ```

   It appears even when the key is valid and `api.anthropic.com` is an allowed host. For other messages, Anthropic's troubleshooting guide for limited sandboxes matches each to its call and fix.

4. **Identify the credential.** Record its kind and its owner. Claude API access tokens and other Claude credentials can fail on the listed calls, as API keys can.

5. **Consider the date.** Before December 14, 2026, the API accepts many affected calls, the second-organization Messages call among them. That explains how code can have run cleanly for a time and still be affected.

6. **Hand off the fix.** Ask the owning team to move the call out of the sandbox. As a stopgap, do not substitute an API key or access token from the organization that runs the session.